Either of two signs brings a Claude Messages API request under a particular set of data handling terms. One is the wait tool, which Claude calls to pause until a slow tool's result comes in. The other is a `tool_result` block marked `status: "running"`, which leaves a call open. A `/v1/messages` request showing one or both gets no HIPAA eligibility, while zero data retention eligibility holds, apart from restrictions on Covered Models and conversations on a message thread. The terms belong to the async tools feature.